**Can someone walk me through what this does to a stored user profile? The body has a new `name` plus `"metadata": {"plan": "pro", "region": ""}`.**

Sent to `POST /v1/user_profiles/{id}` on Claude Platform, that body follows two different rules. The new `name` replaces the old one outright, as `access_type` would, and as each field sent inside `external_user_details` would. `metadata` is merged one key at a time instead. Here `plan` is overwritten with `"pro"`, and `region` is deleted, because an empty string removes a key. Any other metadata key already on the profile, say `tier`, isn't mentioned in the request, so it keeps its current value.